# Design note: a Claude Code mod that observes message traffic

**Goal.** Show a toast for each message entering or leaving a Claude Code session, without altering any of them. A mod is plugin code whose hooks run on events and act through the mods API, `$`.

**Events.** Two events cover both directions. `session.receive` fires when a message arrives for this session, before Claude reads it. `session.send` fires when a message is about to leave, from either the SendMessage tool or a mod. Returning `next(e)` from each passes the message through unchanged.

```javascript
on('session.receive', async ($, e, next) => {
  $.ui.toast('In (' + e.origin.kind + '): ' + e.text)
  return next(e)
})

on('session.send', async ($, e, next) => {
  $.ui.toast('Out (' + e.origin.kind + '): ' + e.text)
  return next(e)
})
```

**Origin values differ by direction.** On an incoming message, `e.origin.kind` takes values such as `peer` or `peer-send-message` for another session or agent, `task-notification`, or `scheduled-trigger`. On an outgoing message it is `model` or `plugin`, and `e.to` holds the recipient.

**What the observer misses and what it sees early.** A message that the session's inbound controls refuse on arrival never fires `session.receive`. A message held for the user's approval does reach the hook first, so the toast can display text the user hasn't approved yet. The receive hook's `next(e)` rejects when the message isn't delivered.

**Choices rejected.** A receive hook can return `{ consumed: reason }` to keep a message from Claude, but an observer has no use for that. Filtering on the sender's name was also ruled out, because that name is whatever the sender wrote.